**Code review: a streaming loop for Claude on Amazon Bedrock (Python)**

The submitted code calls `converse_stream`, the Amazon Bedrock function that streams Claude's text as it is generated. Here `client` is the Bedrock client, `messages` is the conversation and `model_id` identifies the Claude model.

```python
response = client.converse_stream(messages=messages, modelId=model_id)

for event in response["stream"]:
    chunk = event["contentBlockDelta"]["delta"]["text"]
    print(chunk)
```

**Comment 1: the filter is missing.** The path `event["contentBlockDelta"]["delta"]["text"]` is the right place to find a text chunk. The loop applies it to every event, though, and the stream also yields other types, such as `messageStart`. Guard the lookup with `if "contentBlockDelta" in event:`.

**Comment 2: each chunk lands on its own line.** Python's `print` adds a newline automatically. Pass `end=""` to drop it so that the streamed text reads naturally.

**Comment 3: the full message is lost.** Nothing keeps the chunks after they are printed. Set `text = ""` before the loop and add `text += chunk` inside the filter.

The revised loop applies all three changes:

```python
text = ""
for event in response["stream"]:
    if "contentBlockDelta" in event:
        chunk = event["contentBlockDelta"]["delta"]["text"]
        print(chunk, end="")
        text += chunk

print("\n\nTotal Message:\n" + text)
```

**Comment 4: two items remain before this goes into a real application.** An application would typically store the complete message after streaming finishes, and the accumulated `text` is the value to save. It would also handle errors that might occur during streaming, which neither version of the loop does yet.